Diego works on game scripts with his editor on the left and Claude Code squeezed into a thin column on the right. Scrolling feels too fast, and he wants to see the full range of choices before picking one.

Typing `/scroll-speed` in Claude Code 2.1.326 brings up a slider, which that release added. The slider shows every value and fits narrow terminals, so his thin column is wide enough for it. It takes the Home and End keys. It also takes clicks, but only in fullscreen, so outside fullscreen Diego uses the keyboard.

The `/autocompact` command received the same slider in 2.1.326, with the same behavior: every value shown, Home and End supported, clicks in fullscreen, and a layout that fits narrow terminals.